The GitHub access feature gives a Claude Managed Agents session two separate routes to GitHub. The first route is mounting: repositories are mounted in the sandbox, the environment where the session's tools and code run. The second route is the GitHub MCP server, which is the one used for pull requests. Repository mounting and the MCP server are both parts of this single feature.